**Our Claude eval runner defaults to "pass" when the grader crashes, since that isn't the model's fault. That's the safe direction, isn't it?**

A silent pass corrupts the headline score just as a silent 0 does. Either default mixes a non-model event in with real answers. Your runner needs explicit handling for six such events:

1. A timeout.
2. An API or rate-limit error that persists after retries.
3. Unparseable output.
4. A response cut off at `max_tokens`.
5. A tool that threw.
6. A grader that itself failed.

Trace what the code does in each situation. Attempts that never produced scorable output go to an `errors.jsonl` sidecar with a failure class, while responses clipped at `max_tokens` stay as result rows marked `status: truncated`.